The social-content-engine skill in Anthropic's small-business plugin requires a date check before Claude stages posts in HubSpot. Ahead of calling `POST /social/posts`, Claude compares each post's `scheduledAt` with the current UTC time. When a date has passed, Claude tells the owner and asks what to do, in words like these: "The post scheduled for April 30th has already passed. Should I skip it, or reschedule it to next week?"